**Q: How fast is agent autonomy growing, according to Anthropic's Claude Tag write-up?**

Anthropic's post on agent identity in Claude Tag stated that the length of a task an AI agent can reliably complete on its own had been doubling roughly every four months. The post offered that figure while explaining why an agent in a shared channel shouldn't simply run on one user's permissions. Agents now schedule tasks for later and react to events long after the requester has logged off, working largely autonomously. That growing autonomy was one of two reasons Anthropic gave for agent identity, the model in which Claude has its own workspace accounts; the other was multiplayer teams.